For building a Zoom integration on the server side in JavaScript or TypeScript, the framework covered by the partner-built Zoom plugin for Claude is Rivet, the Zoom Rivet SDK. The plugin, published in Anthropic's knowledge-work-plugins repository on GitHub, includes a skill named `rivet-sdk` whose overview states: "Rivet is a server-side framework for Zoom integrations in JavaScript/TypeScript." Links in that overview lead to pages on architecture and lifecycle, high-level scenarios, a getting started pattern, a multi-client pattern, a reference map, sample validation and common issues.